**We have daemons listening on our Kubernetes nodes. I assume moving to the stricter egress mode hides them from sandbox pods?**

Changing modes won't help there. The network policies of the `cma-sandboxes` Helm chart, which runs Claude Managed Agents (beta) sandboxes one per session, don't cover the ports that the cluster's own nodes listen on. That holds on every cluster: GKE, Amazon EKS, or any other. It also holds whether you use the default egress mode or `fqdnGke`, the host allowlist offered on GKE with Dataplane V2.

Isolating the nodes is left to you as the cluster's operator. The chart's install guide in the `anthropics/anthropic-cli` repository on GitHub covers it under the heading "Node isolation you own."